**Q: I'm an Owner at a healthcare organization on Enterprise. What's the checklist for locking Claude Tag down to PHI-free Slack channels, and where are the settings?**

Every setting is at `claude.ai/admin-settings/claude-tag`, and the workspace and channel settings are on the **Channels** tab under **Claude's access**. To keep Claude Tag, the Claude app for Slack, in channels free of protected health information (PHI):

1. Turn Claude off everywhere by default.
2. Reset workspaces and channels that have their own setting.
3. Turn Claude on only in channels approved as PHI-free.
4. Turn off direct messages.
5. Block channel names that signal PHI.

Limiting Claude to approved channels requires the Enterprise plan. Claude Tag isn't covered by Anthropic's Business Associate Agreement, so review the setup with your legal and compliance teams before turning Claude on.